**Which part of the Resend plugin handles the email API, and is it limited to sending one message at a time?**

API work goes to the skill named `resend`, one of five in the Resend plugin listed in the Claude plugin marketplace. It is not limited to single messages: it covers sending transactional emails either singly or in a batch.

The `resend` skill is for working with the Resend email API more broadly, too. Its uses include receiving inbound emails via webhooks, managing email templates, tracking delivery events, and managing domains. That means both directions of mail, outbound transactional sends and inbound messages arriving through webhooks, fall under this one skill.